**`ask` persists after approval**

`ask`, as a value of a tool call's `evaluated_permission` in Claude Managed Agents (beta), doesn't change once you approve the call. After reconnecting to a paused session, search its events for your earlier `user.tool_confirmation` before sending a new one. Some calls should be skipped entirely: those whose session thread has terminated, and those for which the thread already shows an `agent.tool_result` or `user.custom_tool_result` that you didn't send.